**Claude Platform on AWS: prompt caching for Messages only, or agents too?**

Both. Claude Platform on AWS is one of three platforms that offer prompt caching through two APIs; the others are the Claude API and Claude Models on Google Cloud (Anthropic managed). On all three, the support is the same:

| API | Status | Models |
| --- | --- | --- |
| Messages API | Available | All models |
| Managed Agents | Beta | All models |

The way you use it differs by API. Messages API requests opt in with `cache_control`, at the top level or on blocks, while Managed Agents has caching always on. Don't confuse Claude Platform on AWS with Amazon Bedrock, where prompt caching is listed for the Messages API only.